The `workspaces` attribute of `anthropic_telemetry_destination`, in the Anthropic Terraform provider, says which of an organization's workspaces an OpenTelemetry destination covers. It has three optional nested blocks: `all`, `include` and `exclude`. Both `include` and `exclude` take `workspace_ids`, a set of at most 100 workspace IDs of the form `wrkspc_...`, and the order of the IDs does not count. Without IDs, `include` covers no workspace and `exclude` covers all of them.

```terraform
resource "anthropic_telemetry_destination" "example_telemetry_destination" {
  endpoint_url = "https://gateway.example.com"
  workspaces   = { all = {} }
}
```